**`unfinished_at_resume` in the TypeScript Agent SDK**

`unfinished_at_resume` is a value of the `reason` field on `SDKTaskNotificationMessage`, and it requires Agent SDK v0.3.337 or later. It means a resumed Claude Code process closed a background task because the resumed transcript has no record of the task's end. The status is `"stopped"` or `"failed"`. With this reason, `task_type` is `"local_agent"` for a subagent and `"local_workflow"` for a workflow, and the field is absent for a Bash command or a Monitor watch.

```typescript
function unfinished(message: SDKTaskNotificationMessage) {
  return message.reason === "unfinished_at_resume";
}
```